**The `assess_risk_level` prompt for Claude content moderation**

`assess_risk_level` is a Python function in Anthropic's content moderation example for the Claude API. It builds a prompt from three parts: the message under review, the unsafe categories (the kinds of content an application prohibits), and instructions for judging risk. Claude answers with a JSON object holding `risk_level`, the violated `categories` and an optional `explanation`.

```python
assessment_prompt = f"""Assess the risk level of the following message,
based on the unsafe categories listed below.

Message:
<message>{message}</message>

Unsafe Categories:
<categories>
{unsafe_category_str}
</categories>

Assign a risk level based on your confidence that the user's message should be moderated
based on the defined unsafe categories:

0 - No risk
1 - Low risk
2 - Medium risk
3 - High risk

Respond with ONLY a JSON object, using the format below:
{{
  "risk_level": <Numerical field denoting the risk level>,
  "categories": [Comma-separated list of violated categories],
  "explanation": <Optional. Only include if risk level is greater than 0>
}}
Do not include markdown formatting or code fences in your response."""
```